A batch job with a SPIFFE identity can prove who it is to the Claude API by handing a signed token to Anthropic's token-exchange endpoint. The token has to be the JSON Web Token form of the identity, called a JWT-SVID. If the job holds only an X.509-SVID, it must first obtain a JWT-SVID, since Anthropic will not accept the X.509 form. The feature behind this flow is Workload Identity Federation (WIF) with SPIFFE.